Wedding photographers upload a shoot to a studio's web app, and an agent sorts the photos into albums and writes captions. The studio's backend launches a fresh container for every job, and the developer has been trying to copy pictures into it after it boots.

Self-hosted Claude Managed Agents has a defined pattern for a container that you start for each session. Stage the session's files first, which means gathering that shoot's photos into one directory. Then mount that directory as the container's working directory, the place where the agent's sandbox keeps its files. The agent finds the photos there and writes its albums and captions alongside them. After the container exits, the backend collects the output files.

The studio's own code does the staging and collecting because no API serves the working directory.